**No more pasting script output into a chat**

Every morning, a farm cooperative's IT generalist runs a Python script that fetches storm warnings and pastes the output into Claude for Desktop. She wants the app to call that code itself.

A Model Context Protocol (MCP) tool fits: a function that the LLM can call, with user approval. In the Python MCP SDK (2.4.0 or higher, Python 3.11 or higher), she creates an `MCPServer` and decorates an async function with `@mcp.tool(...)`. The server generates the tool definition from type hints and the docstring. She can optionally pass a `title` and `annotations`. Annotations tell a host such things as that the tool only reads data. They are hints, not guarantees, and a host should rely on them only for servers it trusts.

```python
from mcp.server import MCPServer
from mcp.types import ToolAnnotations

mcp = MCPServer("weather", version="1.0.0", subscriptions=False)

WEATHER_TOOL_ANNOTATIONS = ToolAnnotations(
    read_only_hint=True,
    destructive_hint=False,
    idempotent_hint=True,
    open_world_hint=True,
)

@mcp.tool(title="Get Weather Alerts", annotations=WEATHER_TOOL_ANNOTATIONS)
async def get_alerts(state: str):
    """Get weather alerts for a US state."""
    ...
```